`BetaClaudeTagGuestPolicy` is a type in the beta Claude Tag API that sets what Claude does in a Slack channel while a Slack guest is in it. The policy applies to everyone in the channel, and it changes nothing in a channel that has no Slack guests. It is one of three types, and more types can be added:

```
BetaClaudeTagGuestPolicy = BetaClaudeTagGuestPolicyAllow or BetaClaudeTagGuestPolicyRestrict or BetaClaudeTagGuestPolicyChannelOnly
```